**Is the description on an MCP resource just for people browsing a list, or does it matter to the model? Wondering if it's worth filling in.**

It can matter to the model. In the Model Context Protocol (MCP) 2026-07-28 schema, `description` is an optional string on a `Resource` that says what the resource represents. Clients can use it to improve the LLM's understanding of which resources are available, so think of it as a "hint" to the model.

```json
{
  "uri": "file:///project/src/main.rs",
  "name": "main.rs",
  "description": "Primary application entry point"
}
```

A resource without `description` is still valid, and the schema says clients can use the field without requiring them to. The label meant for UI and end-user contexts is a separate field, `title`.